A legal operations manager notices that her team's drafting agent repeats the same formatting mistake every week, and that lawyers keep restating the same preferences. She wants it to get better from past runs.

Claude Managed Agents comes with Memory and Dreaming, two features that use session durability, meaning that each run's events are kept in a persistent log. Dreaming is a scheduled process that reviews agent sessions and memory stores, extracts patterns, and curates memories so that agents improve over time.

The work happens between sessions. Dreaming refines memory by reading from the persistent session logs, which is how it can improve from recurring mistakes and from user preferences, the two things the manager keeps seeing.